Whether you manage your organization in the Claude Console at `platform.claude.com` or in Claude Enterprise at `claude.ai`, swapping out a management key follows one sequence: make the successor, move the program over, and remove the predecessor last. This is the procedure for replacing an Admin API key. Console Admin API keys and Enterprise Admin API keys share it, although each kind is created and deleted in its own place.